# Worked example: turning one query into a reusable Agent Skill

Suppose a session with an agent ended in a working analytical query: join `orders` to `customers` on `customer_id`, keep rows where `region = 'EMEA'`, and sum `amount`. The goal is to capture that work in `SKILL.md`, the instruction file of an Agent Skill.

Copying the query in as written would help with that one request only. Skills should favor procedures over declarations, which means teaching how to approach a class of problems instead of what to produce for a single instance. The general method behind the query reads as follows:

```markdown
1. Read the schema from `references/schema.yaml` to find relevant tables
2. Join tables using the `_id` foreign key convention
3. Apply any filters from the user's request as WHERE clauses
4. Aggregate numeric columns as needed and format as a markdown table
```

Specific details still have a place beside the method. A template for the output format, a constraint like "never output PII," and instructions for a particular tool are all valuable, provided the overall approach generalizes.

The next addition is a gotchas list, which records environment facts that defy reasonable assumptions. In this example environment, `users` is soft-deleted, so a query without `WHERE deleted_at IS NULL` returns deactivated accounts. One user ID appears as `user_id` in the database, `uid` in the auth service and `accountId` in the billing API. A 200 from `/health` shows only that the web server is running, even with the database connection down, and `/ready` checks full service health.

For the flexible steps, include reasons. Explaining why can beat a rigid directive there, because an agent that grasps the purpose makes better context-dependent choices.